**Q: Since Claude Tag domain updates are partial, unblocking a host should just be `{"action": {"type": "allow"}}`, right?**

No. Switching the action is an exception to partial updates. When a Claude Tag domain entry moves from block to allow, or from allow to block, the request carrying the new `action` must also carry three fields in `match`: `ports`, `methods`, and `path_patterns`. Leave any of them out and the Claude Tag API answers `400` with no error code.

All three have to travel in that same request, so setting them in an earlier update doesn't satisfy the rule. For updates that don't switch between allow and block, omitted fields keep their stored values as usual. The Claude Tag API is a beta feature for Claude Enterprise organizations only.